**The conformance tests for the Postgres session store example all get skipped on my machine. What am I missing?**

You need a real database and the `SESSION_STORE_POSTGRES_URL` variable. Conformance tests check an adapter against the behavioral contracts of `SessionStore`, and for the reference Postgres adapter of the Claude Agent SDK for TypeScript they are live-only, since no in-process Postgres mock comparable to `ioredis-mock` exists. They skip automatically unless that variable is set:

```bash
docker run -d -p 5432:5432 -e POSTGRES_PASSWORD=postgres postgres:16-alpine
cd examples/session-stores/postgres
npm install
SESSION_STORE_POSTGRES_URL=postgresql://postgres:postgres@localhost:5432/postgres \
  npm run test:live
```

Every run creates a table with a random suffix and `DROP`s it on teardown. The adapter is reference code, not published to npm or maintained for production.